**Q: I'm new to this. What does the smallest working Zoom video chat component look like in React?**

The quick start for `@zoom/videosdk-react` in the Zoom plugin's React Hooks reference needs two hooks and two components. `useSession(topic, token, userName)` joins the session and `useSessionUsers()` lists the participants. The component returns early with a message while `isLoading` or `isError` is true. Once `isInSession` is true, it renders one `VideoPlayerComponent` per participant inside a `VideoPlayerContainerComponent`.

```tsx
function VideoChat() {
  const { isInSession, isLoading, isError } = useSession(
    "session123",
    "your_jwt_token",
    "User Name"
  );

  const participants = useSessionUsers();

  if (isLoading) return <div>Joining session...</div>;
  if (isError) return <div>Error joining session</div>;

  return (
    <div>
      {isInSession && (
        <VideoPlayerContainerComponent>
          {participants.map(participant => (
            <VideoPlayerComponent
              key={participant.userId}
              user={participant}
            />
          ))}
        </VideoPlayerContainerComponent>
      )}
    </div>
  );
}
```